A gardening-advice app sometimes hands a conversation from Claude Fable 5.2 to a different model. Its developer has started writing a filter that strips the old reasoning out first, fearing a crash or a charge for text the second model can't use.

Neither fear applies, because the Claude API does this work itself. When a conversation leaves Claude Fable 5.2 for another model, the API drops the `thinking` blocks that the new model is unable to read. The request succeeds with no error, and the dropped input tokens aren't billed.

This holds for each way the hand-off can occur: a router switch, a client-side retry, or a classifier refusal fallback, where a request declined by a safety classifier is re-run on another model. The practical effect is that the new model continues without the dropped reasoning.